**Producing a value an Owner can compare on the tunnel page**

Both adding a certificate authority (CA) to a Claude Enterprise MCP tunnel and confirming that one is active call for the same value: the SHA-256 fingerprint of your CA certificate. Change into the folder containing `ca.crt`, then use `openssl x509`, piped through `cut` and `tr` to drop the label and colons and lowercase the hex digits:

```bash
openssl x509 -in ca.crt -noout -fingerprint -sha256 | cut -d= -f2 | tr -d : | tr A-F a-f
```